**Q: I know all forty of my tools up front but only want to expose them gradually. Is defining each one inline, when it's needed, the intended pattern?**

For tools you already know at the first request, no. Declare them in `tools` with `defer_loading: true` and show each one later by reference, keeping at least one tool non-deferred. Definition by value, under the Claude API beta `inline-tools-2026-09-15`, suits tools that are new or changed partway through.

A tool added by value can be deferred too. The flag goes inside `definition` in the `tool_addition` block:

```json
{
  "type": "tool_addition",
  "tool": {
    "type": "tool_definition",
    "definition": {
      "name": "export_report",
      "description": "Export a report as CSV.",
      "input_schema": {"type": "object"},
      "defer_loading": true
    }
  }
}
```

A deferred definition like this one must never carry `cache_control`.